**Can I pull all of last quarter's Claude spend in one call to `/v1/organizations/analytics/cost`?**

No. On the beta Usage and Cost Analytics endpoints (`/v1/organizations/analytics/usage` and `/v1/organizations/analytics/cost`), one request covers 31 days at most, so a quarter has to be split into several requests whose results you combine. If you ask for one-minute buckets (`time_bucket_width=1m`), the maximum span drops to 24 hours.

Check the start date as well. `starting_at` is a required parameter, and it has to meet two conditions: it falls on or after 2026-01-01, and it is no more than 456 days in the past. A quarter that began in 2025 is therefore outside what these endpoints accept, at least for its 2025 portion.